Rosa owns her design firm's Claude organization and has been asking colleagues by email not to point Claude at files tagged "Unreleased." Reminders get forgotten, so she wants an actual setting.

Sensitivity label blocking, in beta for Claude Enterprise plans, fits. An Owner or Primary Owner connects a Microsoft Entra tenant (one per Claude organization) and picks Microsoft Purview sensitivity labels from a list. Claude then doesn't work with content carrying those labels in the Microsoft 365 connector or in Claude for Excel, PowerPoint, Word, and Outlook.

The restriction holds even when the person asking can normally open the file, and nobody's Microsoft 365 permissions change. Some files and surfaces aren't covered, so Rosa should keep the firm's own access controls and not treat this setting as their replacement.